A setup script for a code-migration tool worked for months against hosted Claude Managed Agents. Pointed at the company's new self-hosted server, it fails with a `400` error at the step that creates the place where the agent's work runs.

The script is trying to create a cloud environment, and cloud environments aren't available on a self-hosted Claude Managed Agents server. Any request to create one returns `400`.

The replacement has two parts. The developer creates a `self_hosted` environment and then deploys workers for it. The second part is easy to forget, because a session starts even when no worker exists and then stalls with no error at the first call that needs one. Keeping a worker polling the new environment prevents that stall.